**What fields can I count on in a Claude Managed Agents webhook body? I want the workspace and the event time.**

Both are there. All Managed Agents (beta) webhook events share one structure:

```json
{
  "type": "event",
  "id": "whe_...",
  "created_at": "2026-03-18T14:05:22Z",
  "data": {
    "type": "session.status_idled",
    "id": "sesn_...",
    "organization_id": "...",
    "workspace_id": "..."
  }
}
```

The outer `id` identifies the event. Inside `data` you get the event type to switch on, the ID of the resource to fetch, and the organization and workspace IDs.

For timing, use `created_at`, which records when the event occurred. The Java and PHP SDKs call it `createdAt`; C# and Go call it `CreatedAt`. The `webhook-timestamp` header is a different clock, marking when a given delivery attempt was signed.